A Bash command that gets approved without the user ever seeing a permission prompt can be the work of a Claude Code mod (a plugin whose code runs inside Claude Code) that hooks `tool.check`, the event for approving or denying a call ahead of the prompt. Where Claude Code's built-in guard mod loads, deny rules by default outrank a user's mod for Claude's calls. A Bash command altered before execution points to `tool.call`, which exposes all tool calls for editing, while the equivalent for prompts is `prompt.submit`. All three appear on the `hooks:` lines of `claude plugin validate`.